Claude Fable 5 shows its full range only when it is tested on demanding work. An evaluation built entirely from simpler workloads tends to undersell what the model can do. The teams that get the best outcomes point Claude Fable 5 at the hardest problems they have not yet solved. This does not mean easy work suffers: on more straightforward tasks the model performs reliably as well.